**Q: Code review question. A teammate's Claude Managed Agents script has a bare `sleep 1` after it opens the `ant` event stream. I'd prefer to wait for a "connected" line instead. What does `ant` print on connect?**

Nothing at all, which is why the sleep is there. `ant beta:sessions:events stream`, the Anthropic CLI command that streams a beta Managed Agents session, stays silent when the connection is established, so the script has no output to wait for. The stream also carries only events emitted after it opens, so an event sent too soon can still be missed even when the commands are in the right order.

Keep the pause between opening the stream and sending the first message:

```sh
exec {stream}< <(ant beta:sessions:events stream --session-id "$SID" --format jsonl)
sleep 1
ant beta:sessions:events send --session-id "$SID" \
  --event '{type: user.message, content: [{type: text, text: "Summarize X"}]}'
```